**I know how chat prompts usually go out, but I can't find where my text enters a Claude Managed Agents session in Ruby. Is there a message method?**

User input travels as an event. You post a `user.message` event to the session with `client.beta.sessions.events.send_`:

```ruby
client.beta.sessions.events.send_(
  session.id,
  events: [{
    type: "user.message",
    content: [{type: "text", text: "Review the auth module"}]
  }]
)
```

Three details matter. The method is `send_`, with a trailing underscore that avoids shadowing `Kernel#send`. `events:` is an array, even for a single event. `content` is an array of blocks, here one `text` block. Open the session's event stream before making this call, because the stream delivers only events that occur after it opens.